# Timeline of a conversation: what a Java request to the Claude API sets, and when

This timeline follows three non-beta features of the Anthropic Java SDK, all on `client.messages()`: user profiles, cache diagnostics and programmatic tool calling.

## Before the first request

The application obtains a user profile. `client.userProfiles().create(...)` makes one, `.retrieve(id)` fetches one by id, and `.list()` enumerates them. The returned id is kept for later.

If code execution is going to call one of the application's tools, which is programmatic tool calling, that `Tool` names its permitted caller. `CodeExecutionTool20260120` and `ContentBlockParam` are the feature's other key types.

```java
.addAllowedCaller(Tool.AllowedCaller.CODE_EXECUTION_20260120)
```

## First request

The profile id goes onto `MessageCreateParams` through `.userProfileId(id)`. The block to be cached is marked with `CacheControlEphemeral`. Cache diagnostics refers each request to the message before it, and at this point none exists, so the id is null:

```java
.userProfileId(id)
.diagnostics(DiagnosticsParam.builder().previousMessageId((String) null).build())
```

The `(String)` cast has to stay. With a bare `null`, the call to `previousMessageId` is ambiguous.

## Following request

Two values now come out of the earlier response. The message id replaces the null in the diagnostics, and programmatic tool calling sends back the id of the container:

```java
.diagnostics(DiagnosticsParam.builder().previousMessageId(previous.id()).build())
.container(previous.container().get().id())
```

Here `previous` is the response to the first request. The first line belongs to cache diagnostics and the second to programmatic tool calling.